The deal-screening skill in Anthropic's private-equity plugin (GitHub repository anthropics/financial-services) lays out its workflow in four steps. Step 1, "Extract Deal Facts", gathers information from the materials provided. Step 2, "Screen Against Criteria", compares the deal with the fund's investment criteria. Step 3, "Quick Assessment", gives a verdict with arguments on both sides and questions for a first call. Step 4, "Output", produces a one-page screening memo.